**The Zoom Meeting SDK authentication requirement (2026 update)**

The Windows Meeting SDK reference in the partner-built Zoom plugin (anthropics/knowledge-work-plugins) carries a notice titled "Authentication Requirements (2026 Update)" and marked as important. It says: "Beginning **March 2, 2026**, apps joining meetings outside their account must be authorized." The condition is specific, covering Zoom Meeting SDK apps that join meetings beyond their own account. For details, the reference points readers to `bot-authentication.md`.